To keep the main data file clean without losing evidence, values go in one `.csv` file while quotes and locations go in a companion `_sources.csv`. That CSV pair is written on every run, as is a markdown table for review within the session. A spreadsheet completes the three formats, either Excel (`.xlsx`) or Google Sheets, and Claude is directed to ask which one the user works in rather than guess. This is Step 5 of `/tabular-review`, a skill in the corporate-legal plugin from anthropics/claude-for-legal.